`memory/people/{name}.md` is the path pattern for a person profile in the memory-management skill of Anthropic's productivity plugin (repository anthropics/knowledge-work-plugins). The template opens with the person's "also known as" names, role, team and who they report to. Communication, Context and Notes sections come after that. The skill's made-up sample begins:

```markdown
# Todd Martinez

**Also known as:** Todd, T
**Role:** Finance Lead
**Team:** Finance
**Reports to:** CFO (Michael Chen)
```